Several warning signs mark a CLAUDE.md file as needing attention. Some show staleness or breakage: pointers to files or folders that were deleted, old tech versions, and commands bound to fail because of wrong paths or missing dependencies. Others show weak content: template text pasted in uncustomized, advice too generic for the project, unfinished "TODO" items, and the same information repeated in more than one CLAUDE.md file. These seven are the red flags listed in `quality-criteria.md`, a reference file of the claude-md-improver skill in the CLAUDE.md Management plugin.